Keeping `plugin_01Hq3vX8kZcN2mB7pR4tY9wL` while giving Claude `plugin_01Mr2wP7sU3aJ8vX5cY6nS9t` in Slack requires naming both IDs. Leave the first one out and it is dropped, since the Claude Tag Bundle's list gets replaced as a whole. The Python SDK method for this is `update`, part of the beta Claude Tag API for Claude Enterprise organizations:

```python
client = anthropic.Anthropic()

client.beta.organization.claude_tag.bundles.plugins.update(
    "capp_011CZkZjLP1cWxj5EtMmdgbq",
    plugin_ids=["plugin_01Hq3vX8kZcN2mB7pR4tY9wL", "plugin_01Mr2wP7sU3aJ8vX5cY6nS9t"],
)
```

The `capp_` value identifies the Bundle, which loads plugins into Claude's sessions.